A warehouse-inventory assistant already calls Claude Opus 5.6 on the `global` endpoint of Claude Models on Google Cloud (Google managed). Its developer adds a second deployment on the `us` multi-region endpoint, assuming that the earlier setup carries over.

Data sharing, the setting that gives Anthropic access to your prompts to Claude Opus 5.6 and its responses, has a final step that is done per location. After consenting to the Advanced AI Safety Addendum and enabling the model, send a `setPublisherModelConfig` request for `claude-opus-5-6` for every location in use, here both `global` and `us`. Each request sets two fields:

- `publisherModelConfig.dataSharingEnabledProvider` to `ANTHROPIC`
- `updateMask` to `dataSharingEnabledProvider`

The second field matters. If `updateMask` is omitted, the request replaces the other settings for the model, such as logging. Projects that need zero data retention should leave data sharing off.